**Q: Can Claude Cowork check for a new variance workbook on its own and build the slides, without me starting it each time?**

Yes, set it up as a scheduled task. Type `/schedule` in the prompt, or open Scheduled in the Claude Cowork sidebar. For example:

```
/schedule Every Monday at 9am, if a new variance workbook is in FY26-Close/Board-prep, build the three exec slides from it and write the .pptx to that folder.
```

This creates a task that runs every Monday at 9:00am. With your customized skill, it builds the headline, drivers and outlook pages from the newest variance workbook and writes the .pptx to the board-prep folder.